**Planning without the requirements committee**

Traditional planning collects requirements by committee, refines them through workshops and sign-offs, and ends in a manual write-up. The AI-native software development lifecycle (SDLC) has Claude work directly from the sources instead, synthesizing the pain points into a file that people can read and machines can act on. In Claude Academy's AI-native SDLC playbook, that Plan-stage file is named `intent.md`.